Archive distribution was a feature in an earlier revision of SEP-2640, the Model Context Protocol (MCP) Skills Extension created on 2026-04-23. It let a skill entry advertise pre-packed archives of the entire skill directory, in gzip-compressed tar and ZIP formats, as an alternative retrieval form alongside the skill's `uri`. The Core Maintainers removed archives during review. The final extension therefore does not include them, and it exposes each file of an Agent Skill as its own MCP resource.